**Why a Managed Agents agent can lose its inference region after an update**

Updating an agent in Claude Managed Agents (beta) replaces the `model` object as a whole, so a region that was configured earlier is cleared if the new object does not repeat it. With no region set, requests use the workspace's `default_inference_geo`, just as they do for an agent created through `POST /v1/agents` without one. To keep model inference in a chosen geographic region, the update has to include the field again. That field is `inference_geo`.